Following an office move, Beatriz, a telephony administrator at a logistics company, wants to see which Zoom Phone users are on the default emergency address and which are nomadic emergency services users. She tried to work out the permission names from the endpoint titles and wants the exact strings.

The granular scopes reference in the partner-built Zoom plugin (anthropics/knowledge-work-plugins repository) gives the OAuth scope, or permission string, for each endpoint. According to it, the Dashboard endpoint "List default emergency address users" uses `phone:read:default_emergency_address:admin` or `phone:read:default_emergency_address:master`. "List nomadic emergency services users" uses `phone:read:nomadic_emergency_services:admin` or `phone:read:nomadic_emergency_services:master`.

Neither scope name contains `list_` or `users`, even though both endpoint titles begin with "List" and end with "users". Beatriz requests both read scopes to build her two lists.